The scaffold density cap in the science reference of Anthropic's `k12-lesson-differentiation` skill limits embedded scaffolds to 1–2 per task, with the instruction "DO NOT EXCEED." Embedded means printed on every problem or task, such as an organizer, sentence support or hint text, and these count toward the cap. Header-level features do not count; examples are a vocabulary box or a CER (claim, evidence, reasoning) frame at the top of the worksheet. Teacher-side tools, such as support stations available on request and conferring prompts, are also excluded.